**`BetaManagedAgentsMemory`**

`BetaManagedAgentsMemory` is the object, with `type: "memory"`, that represents a text document at a path inside a memory store. The beta Claude API endpoint List Memories returns it with the fields shown here: its own `id`, a `path`, `content`, `content_sha256`, `content_size_bytes`, `memory_store_id`, `memory_version_id`, `created_at` and `updated_at`. Under the default `view=basic`, `content` is `null`.

```json
{
  "id": "mem_011CZkZ9X2dpNyB6YbtxvB6e",
  "content_sha256": "ba7936d94c84d948a2232088f78228f175df6a8353b2d5bc9228eee5794a0024",
  "content_size_bytes": 28,
  "created_at": "2026-03-15T10:00:00Z",
  "memory_store_id": "memstore_01Wf3kQ8tZxB2mVr7HcJ4aNd",
  "memory_version_id": "memver_011CZkZBJq5dWxk9fVLNcPht",
  "path": "/preferences/formatting.md",
  "type": "memory",
  "updated_at": "2026-03-15T10:00:00Z",
  "content": null
}
```